**All tunnels come back clean after an Owner account scare**

Sometimes a Claude Enterprise incident is confined to an Owner's account, and none of the MCP tunnels turns out to carry an unknown certificate or token. The response then ends: the Owner informs the engineer and archives nothing. Had one tunnel held an unknown certificate or token, only that tunnel would be archived and put through the remaining steps. Archiving is permanent, and in this account-only case it comes after the check of each tunnel.